Does one check suffice for a Model Context Protocol (MCP) SEP, or must every MUST be covered? Without a defined bar, that question would be argued again for each proposal. The adopted answer redefines "sufficient" as "the file is complete": no MUST, MUST NOT, SHOULD or SHOULD NOT lacks a row, and no row lacks either a check or a written exclusion reason. The file in question is the traceability file (`sep-NNNN.yaml`) in the conformance repository, introduced by SEP-2484, created on 2026-03-27, so that coverage can be audited.